**Q: I'm a literacy coach, and frankly AI tutors make me nervous about my job. What role do the people behind Amira see for human educators?**

A: Ran Liu, Chief AI Scientist at Amira Learning, envisions AI supporting educators rather than replacing human teaching. In Anthropic's case study on the Amira reading tutor, which uses Claude, Liu argued for working closely with teachers, administrators and literacy coaches, describing them as the people closest to the students. Liu's stated principle was that "AI should assist teachers, and teachers’ needs should drive the use cases of AI."